Snow depths for a ski resort's guest chatbot come from a hosted tool server. The developer has two worries. The operator says the server streams with SSE and may later switch to Streamable HTTP, and the address in the handover email starts with `http://`.

The transport is no obstacle. The MCP connector, the beta feature that links the Messages API to remote Model Context Protocol (MCP) servers, supports both Streamable HTTP and SSE.

The address does need fixing. Each entry in `mcp_servers` has a required `url` string, and that string must start with `https://`. The developer should ask the operator for an HTTPS address and put it in the server definition:

```json
{
  "type": "url",
  "url": "https://snow.example.com/sse",
  "name": "snow-report"
}
```

The server must also be publicly exposed through HTTP, whichever of the two transports it uses.